**The allowlist entry: timing and scope**

The session allowlist entry for the eval runner lets `/claude-api hillclimb` start that command without a permission prompt. It should be in place before the first unattended round: the user is shown the exact runner command and asked to allow it for the session, so that no prompt can stall a round with nobody watching. Its scope is that one command and nothing more, since whatever the command executes runs under the user's standing approval.